With the API key moved out of `X-Api-Key`, an Anthropic SDK has only one header left for authentication, and an API key and an authentication token would both need it. That header is `Authorization`, and the consequence under Claude API version `2026-10-21` is that each client holds a single credential. A client that is created without one in code chooses it by following the ranking known as credential precedence.